**Getting a customer's token to Claude Code or an SDK inside a sandbox**

To have a sandboxed agent bill one Linked billing customer, the client needs that customer's access token and no competing credential. Whether the agent runs on Claude Code, the Claude Agent SDK, or the Anthropic SDK, a file can supply the token. You create the profile first, then store the token in its credentials file, direct the client to the profile, and finish by unsetting all other credentials. The mechanism is a configuration profile of type `user_oauth`. Claude Platform OAuth, which includes Linked billing, is in beta.